`batch_size = 100` sets how many embeddings are created and inserted at once in the February 2024 Claude Cookbook Python notebook "Retrieval-augmented generation using Pinecone". The upload loop slices the list of product descriptions into groups of up to 100, embeds each group with the Voyage AI client `vo`, and then inserts it into the Pinecone index. Stored descriptions are embedded with `input_type="document"`. In simplified form, without the notebook's retry logic and progress bar:

```python
batch_size = 100
for i in range(0, len(descriptions), batch_size):
    i_end = min(len(descriptions), i + batch_size)
    descriptions_batch = descriptions[i:i_end]
    res = vo.embed(descriptions_batch, model="voyage-2", input_type="document")
```